**My custom tool is described as "handles tickets". Enough for `auto`?** I also can't see where a policy attaches, since a custom tool isn't part of a toolset. Using Claude Managed Agents.

The policy goes in the tool's own definition: add a `permission_policy` field (`permissionPolicy` in Java and PHP, `PermissionPolicy` in C# and Go), for example `{"type": "auto"}`.

Your description needs more detail. Under `auto`, the server determines whether to allow a call, deny it or ask you, and for a custom tool it relies on the name and description. State what the tool changes, as in "Add an internal note to one support ticket and return the note ID."

Because your application runs custom tools, make it act on each call's outcome and update to the latest SDK version before setting the policy. Managed Agents is in beta.